The payroll-prep skill in Anthropic's small-business plugin still has an outcome when a run cannot be staged through a connector. With neither Gusto nor QuickBooks Payroll connected, Claude produces a validated run sheet, the checked person-by-person payroll, for manual entry. If Gusto's payroll blockers prevent staging through the connection, the result is that run sheet plus a plain-English list of the blockers, and Claude says so without treating it as a failure.